Schema structure, and not `description` text, determines whether a cached structured outputs grammar stays valid on Claude Mythos Preview and models versioned 5.5 or lower. The Claude API compiles each JSON schema into a grammar and caches it. A change to the structure of the schema invalidates that cache. An edit confined to `description` fields leaves the cache intact. Separately, a request that also uses tool use invalidates the cache by changing its set of tools.